An `unbound variable` error that halts a wrapper script in a Claude Code self-hosted environment can mean the script read a variable the runner left unset for that session. The creator's email (`CCR_SESSION_ACCOUNT_EMAIL`), the client surface (`CLAUDE_RUNNER_CLIENT_PLATFORM`), the proxy-authorization listener address (`CLAUDE_CODE_RUNNER_FORWARDER_ORIGIN`), and the Slack values `CLAUDE_CODE_REMOTE_SLACK_THREAD_URL`, `CLAUDE_CODE_REMOTE_SLACK_THREAD_TS`, and `CLAUDE_CODE_REMOTE_SLACK_CHANNEL_ID` may all be absent. Supplying a default avoids the stop:

```bash
"${CCR_SESSION_ACCOUNT_EMAIL:-}"
```

The Bash setting that triggers the error is `set -u`. Self-hosted environments are in public beta for Team and Enterprise plans.